Showing Claude finished summaries is one way to get more structure without redesigning the request. In the Claude Cookbook guide "Summarization with Claude", a plain bullet-point prompt for `claude-sonnet-5-5` gains 3 sample documents, each followed by its summary, introduced with the line "Use these examples for guidance in summarizing:". The examples can help the model understand what is wanted, while the request format stays much as it was in the basic version. This technique goes by the names few-shot and multi-shot learning.